**Worked example: an agent fixes failing tests on a review branch**

A team has obtained self-hosted Claude Managed Agents by asking its Anthropic account team for access. It wants an agent to repair a broken test suite and leave the result on a branch that engineers can review. Putting an agent's changes on a reviewable branch is one of the two cases Git repositories are meant for, the other being code review and questions about code. Had the input been loose files outside any repository, the team would have moved data in and out of the session instead.

The server's settings already allow `github.com` and pushes under `refs/heads/agent/`. The session is created with the repository attached, so it begins with a clone in its sandbox. The agent never holds the access token, because the server adds it while relaying Git traffic.

The prompt reads:

```text
Fetch the latest commits first. Then fix the failing tests
and push your changes to the branch agent/fix-tests.
```

The first sentence asks for a fetch because the server does not update a session's clone, and colleagues may have committed since it was made.

Before the run, an engineer considers what else lives under `agent/`. An earlier branch there holds work the team wants to keep. Agents are able to force push to any allowed branch and wipe out its history, and the Git host alone can stop that, so the engineer protects the branch on GitHub.

When the agent reports that it has pushed, the engineer finds a `git push ref` line in the server log with `outcome` set to `ok`. That value can also appear for a push the host rejected, so she opens `agent/fix-tests` on GitHub and verifies the commits before starting the review.